Daniel administers the Claude platform for his employer, and a scripted change to one team's working area has come back rejected. The response points to an agreement that his organization holds, and the settings look exactly as they did before.

He has met `baa_confirmation_required`, an HTTP 400 error from the Claude platform Workspaces API. It is returned when the organization has a Business Associate Agreement (BAA), which does not cover Enterprise Frontier Safeguards. For that reason the request changed nothing. The error's details object contains only the code:

```json
{ "error_code": "baa_confirmation_required" }
```

The fix lies outside his script. Daniel has to make the change in the Claude Console and confirm there that no protected health information (PHI) will be sent to the Workspace.